**Q: I teach in a clinic and I'm a little skeptical. What problem does Anthropic's legal-clinic plugin claim to address, and what does it leave to the students?**

The plugin's cold-start-interview skill describes law school clinics as structurally capacity-constrained. In its account, a supervising professor manages 5–10 students, each carrying a handful of cases while juggling classes, and the whole workforce turns over every semester. The waitlist grows and people give up waiting. The skill states that the plugin's job is to cut the time cost of the work around the lawyering: intake write-up, first drafts, research starting points and status updates. Its stated aim is that the same students and professor serve more clients, and that students spend more time on analysis and strategy.